Claude Haiku 4.5 has the widest support for extended thinking, the legacy Messages API setting that assigns a thinking budget through `budget_tokens`. It is the only model with the setting available on every supporting platform: the Claude API, Amazon Bedrock, Amazon Bedrock (bedrock-runtime), Claude Platform on AWS, Claude Models on Google Cloud in both Anthropic managed and Google managed forms, and Microsoft Foundry hosted on Azure or on Anthropic.